Three prospects are queued at a theater-scheduling assistant: a new playhouse that will simply use the app, a touring company that wants its own bucket, and an agency that serves Claude to its own clients.

The standard onboarding steps for Enterprise Frontier Safeguards (EFS, beta) on Claude Models on Google Cloud (Google managed) fit only the playhouse, since they cover a new end customer who uses the platform's product and the platform's bucket. The touring company and the agency are special cases with their own rules.

Credentials also change before the first end customer is onboarded. The developer clears the admin token used during storage setup:

```bash
unset ANTHROPIC_AUTH_TOKEN
```

Next, the developer leaves the `ant` CLI's admin profile and either signs in with the CLI to the default workspace or uses another credential for onboarding calls.